**Claude tool specification: `name`, `description`, `input_schema`**

A Claude tool specification is the definition that tells Claude about a function it can call. A complete one has three main parts:

- `name` is the function name, such as "get_weather".
- `description` says what the tool does and when to use it.
- `input_schema` is the actual JSON schema that describes the arguments.

All three sit at the top level of the specification, and only `input_schema` holds the parameter definitions.